Devon manages support for a meal-kit service and needs an agent to handle each ticket fully, in order, until none remain. His draft prompt says only "handle the tickets."

The Claude Cookbook compaction tutorial (November 24, 2025) drives its `claude-sonnet-4-6` agent, running on the Anthropic Python SDK's beta tool runner, with one user message. It numbers the steps: fetch with `get_next_ticket()`, classify with `classify_ticket()`, research with `search_knowledge_base()`, prioritize with `set_priority()`, route with `route_to_team()`, draft with `draft_response()`, complete with `mark_complete()`, then continue to the next ticket. These tools are the tutorial's own `@beta_tool` functions. Rules follow the steps:

```text
- Process tickets ONE AT A TIME in sequence
- Complete ALL 7 steps for each ticket before moving to the next
- Keep fetching and processing tickets until you get an error that the queue is empty
```

Devon can reuse that structure with his own tool names.